**All I get from the WIF exchange is "Authentication failed". Surely the error body should say which check I flunked?**

It won't. When the Claude API denies a Workload Identity Federation (WIF) exchange, the swap of your workload's identity token for an Anthropic access token, the answer is opaque: status `401`, type `authentication_error`, message `Authentication failed`. That text is fixed and stays identical no matter which check rejected you, so parsing it tells you nothing more. Open the authentication history page in the Claude Console instead, at `platform.claude.com/keys/workload-identity?tab=history`, and find the entry for your attempt. In most cases the entry displays the reason for the denial. For GitHub Actions, a mismatched `sub` claim appears there as `match_subject_prefix`.